**Q: I inherited an old Perl system and I'm curious: has the code-modernization plugin been pointed at anything like that, and did its security scan just flag everything?**

It was tried on AWStats, about 43,000 lines of Perl, with Python and FastAPI as the target. Anthropic's Claude Code plugin produced 88 business rules, 2 of them critical, and a six-phase plan that kept replacing AWStats with an existing product open as the alternative.

The security scan did not accept everything it raised. Of 62 findings, it confirmed 48 and refuted 14 as false positives. Nine of the confirmed findings were high severity, and 7 of those were in an optional module that runs as root.